**JAKALA is taking its Claude work outside marketing and into private equity, isn't it?**

Yes. Anthropic's case study says JAKALA has begun extending its AI Factory model beyond marketing activation and into Ardian's private equity operations. The AI Factory is JAKALA's integrated delivery model, which combines proprietary data infrastructure, in-house AI products and production agents in a single governed engagement, with Claude as the reasoning engine. In the Ardian work, JAKALA applies Claude to due diligence and to portfolio company management workflows. The case study also describes adoption as underway at additional European private equity firms, which it does not name.